`client.beta.sessions.events.send()` delivers a task to a Claude Managed Agents (beta) session as a `user.message` event. In the Python pattern that replaces a Messages API loop, this call sits inside the `with` block of an event stream that was opened first. The client then reads events until `session.status_idle` arrives. Below, `session` is an existing session and `task` is the text of the request.

```python
with client.beta.sessions.events.stream(session.id) as stream:
    client.beta.sessions.events.send(
        session.id,
        events=[{"type": "user.message", "content": [{"type": "text", "text": task}]}],
    )
    for event in stream:
        if event.type == "session.status_idle":
            break
```